Fast PDF rendering and image generation are strengths of `pypdfium2`, the Python binding for Chromium's PDF library, PDFium. In Anthropic's example PDF Agent Skill, notes on that library are kept apart from the main instructions, together with other advanced PDF processing features and detailed examples. An author with similar material that the main instructions do not cover can bundle it the same way, in a file Claude opens when a task needs it. Here that file is `pdf/reference.md`.